Who moves a file through a connector on claude.ai affects whether the organization's AI security server rules on it. If Claude does the fetching or sending, a check may not occur, and synced text from a source like Google Drive may be missed too. If a member attaches the item from the connector and it's stored as a file, as images are, it is covered. The feature drawing this line is the file check, part of Inference hooks and in beta for Claude Enterprise organizations.